**`signing_secret`: generated with the endpoint, shown rarely**

`signing_secret` is the string that Anthropic generates together with a Claude API organization webhook endpoint (beta, header `webhooks-2026-10-07`). Its value begins with `whsec_`, and a receiver uses it to verify the signature on each delivery. Just two responses contain the field: the one that creates the endpoint and the one that replaces the secret. Put the value in secure storage as soon as either response comes back.